**Q: My hunch is that a product-level sales average can hide trouble with individual sizes. Does Anthropic's inventory-planner skill agree?**

Your hunch matches it. The inventory-planner skill in Anthropic's small-business plugin tells Claude to compute velocity, or units sold per day, by variant rather than for the whole product. A variant is one version of a product, such as a size. A product that sells well in one size and never in another looks healthy in aggregate while the good size stocks out and the bad size accumulates.

In the skill's example, a 20x25 filter shows 4.1/day with 38 on hand and appears healthy. Split by variant, the 1-inch is running out in four days and the 4-inch has nine months of cover.